To fix one passage of a draft without disturbing the parts that already read well, a user of Claude chat or Cowork takes two steps: select the passage, then type what should be different about it. The edit lands on the selected text only. Anthropic's changelog announces this in-place editing, part of Claude's Artifacts feature, under the title "Highlight part of a draft and Claude edits it right there."